**`session.thread_status_idle`, `session.usage`, `session.status_idle` at the cap**

These three event types mark a Claude Managed Agents (beta) session reaching its budget, in this order:

1. `session.thread_status_idle` arrives with `stop_reason` `budget_reached` as each thread pauses.
2. `session.usage` gives cumulative usage and list cost.
3. `session.status_idle` arrives with `budget_reached`, always directly after the usage event.

Any open workflow run that isn't already idle also gets a `workflow_run.status_idle` event.